At month end, a staff accountant notices that the clearing account his company uses for token swaps still shows a small leftover amount. It should come to nothing, and he suspects the prices on the two sides of the swaps.

The TRES Finance Plugin for Claude Code includes a skill for this, `tres-asc845-swap-reprice-skill`. It reprices swap transaction legs, the individual sides of a swap, under ASC 845 (Nonmonetary Transactions), with the stated aim of ensuring that clearing accounts net to zero. His leftover amount is what the skill's description calls a clearing account residual. The skill is meant to be used whenever a user wants to reprice swaps or fix clearing account residuals, so he can ask Claude Code in those words: reprice the swaps so that the clearing account nets to zero.